**Our gateway alias shows up in the Claude Desktop picker with no Effort control. Why?**

In Claude Desktop on third-party (3P), an ID that doesn't name a specific Claude model, such as a gateway routing alias, gets no **Effort** control, so users can't change its effort level. To fix that, set `behavesAs` on the alias's `inferenceModels` entry to the ID of the Claude model behind it. The alias then gets that model's controls.

```json
{
  "inferenceModels": [
    { "name": "acme-claude-sonnet", "behavesAs": "claude-sonnet-5" }
  ]
}
```

In the in-app configuration window, enter the same ID in the model's **Claude model behind this ID** field. This requires Claude Desktop 4.29.0 or later.